**What happens if I name a model that my organization isn't offered when I set up a Slack channel with the Claude Tag API?**

The channel gets set up, and the settings can be refused with status `400`. The beta Claude Tag API (Claude Enterprise organizations only) returns a body like this:

```json
{
  "type": "error",
  "error": {
    "type": "invalid_request_error",
    "message": "settings.model: must be a model the organization is offered",
    "details": {
      "error_code": "slack_channel_set_up_settings_refused",
      "slack_channel_id": "slch_011CZkZmRt4vNq8sHbYw2KdX"
    }
  },
  "request_id": "req_018EeWyXxfu5pfWkrYcMdjWG"
}
```

In `error.details`, `error_code` names the cause and `slack_channel_id` identifies the channel that was set up. That channel has nothing stored yet. Choose a model that your organization is offered, and then change the channel's settings or send the setup request again.